# Decision guide: formatting a cell in a data pack

A data pack is a standardized Excel workbook of a company's financial data, prepared for investment committee review. The datapack-builder skill in the investment-banking plugin of Anthropic's financial-services GitHub repository tells Claude how to settle the format of each data point.

**What should be read first?** The full context, which has four parts: the tab name, the table title, the column header and the row label.

**Which format follows from that reading?**

| The cell holds | Format |
|---|---|
| Financial data in millions, such as revenue | `$#,##0.0` |
| Operational data, such as a count of stores | `#,##0`, with no dollar sign |
| A percentage, such as a margin | `0.0%` |
| A year | Text, which prevents a comma from being inserted |
| A negative number | Accounting format with parentheses |
| A header | Bold, left-aligned, 11pt font |

**What if the context leaves doubt?** Claude is directed to examine the original source document. The skill's default is the cleaner formatting, which it sums up as "less is more".

**Is the row a subtotal or a total?** Accounting underlines mark the difference, with a single line above subtotals and a double line below totals.

**How is the cell aligned?** Numeric data goes to the right, while text and headers go to the left.

**What applies to the tab as a whole?** On each data tab the top row and the first column are frozen. Column widths are set appropriately, typically at 12-15 characters, and the overall look stays clean and minimal.